A summary table says that a hiking-route recommender built on the Claude API does worst on long requests. Its developer concludes that length confuses the app and starts drafting a step that shortens user input, without opening a single failed conversation.

Eval hill-climbing, reached through the `/claude-api hillclimb` command, asks for the opposite approach. In each round of running a fixed eval (a scored set of test cases) and changing the codebase, failures are diagnosed from the actual transcripts, the records of what happened in each case. Pattern-matching on summary statistics is the shortcut to avoid.

The table shows where scores are low without showing the cause. Reading the failed hiking transcripts might reveal, for instance, that those long requests all mention dogs and the app never checks trail rules. The change for the round is chosen from what the transcripts show.